**Connector categories of the productivity plugin**

The productivity plugin in anthropics/knowledge-work-plugins uses six connector categories. Each has a placeholder, a string in the plugin's files that stands for whatever tool the user connects in that category:

| Category | Placeholder |
|---|---|
| Chat | `~~chat` |
| Email | `~~email` |
| Calendar | `~~calendar` |
| Knowledge base | `~~knowledge base` |
| Project tracker | `~~project tracker` |
| Office suite | `~~office suite` |

Multi-word categories keep the space in their placeholder, as in `~~office suite`.